**When I run /employment-legal:investigation-open, what is Claude told to load before it gets going?**

Two things, in order. The instructions for the `investigation-open` skill in the `employment-legal` plugin of Anthropic's claude-for-legal repository tell Claude to begin by loading the plugin's configuration file:

```
~/.claude/plugins/config/claude-for-legal/employment-legal/CLAUDE.md
```

Next, Claude is to load a reference skill named `internal-investigation` and run that skill's Mode 1 (Open). The plugin's README identifies that `CLAUDE.md` path as the place where your configuration is stored, and says the file survives plugin updates.